The 7-day response period on an Enterprise Frontier Safeguards (EFS) Safety Case is also the deadline for asking for more time. A customer who holds their own bucket brings that request to the platform company that serves them through Claude Platform, and the request has to be made while the period is still running. The company explains this rule to the customer when setting expectations for the linked workspace.